**How do I express "raise the pass rate, but don't let it get more expensive" when my eval tracks three different scores?**

Two keys in `_state.json`, the state file for hill-climbing a Claude-powered app, cover this. `metrics` declares the scores, which may be of different kinds, and `goal` names the target, its direction and what to hold:

```json
{ "goal": {"target": "pass", "direction": "higher", "hold": ["cost_usd"]},
  "metrics": [
    {"id": "pass", "kind": "binary", "label": "Pass"},
    {"id": "quality", "kind": "judge"},
    {"id": "verbosity", "kind": "float", "better": "lower"}
  ] }
```

This pushes `pass` higher while holding `cost_usd`. The best round is picked against the goal. The report's headline is a separate matter: it is the first `binary` metric, or `metrics[0]` if there is none.